The maintainer of an old billing service has few tests, several that fail at random, and almost no monitoring. He doubts that anything automated could show an agent's change is safe.

His situation is a common one, according to Anthropic's article "How to prepare for AI-driven code modernization projects": older systems often have thin test coverage, flaky tests, and little telemetry. Identifying these gaps is part of defining the certificate, the set of conditions that every modernization change must meet.

If a strong certificate will be difficult to support, the article says one of the most useful things to do at this step is to use Claude to build the missing evidence. That can mean standing up a prod-parallel setup, building a replay harness, or writing more tests. He would do this work while defining the certificate in Step 2, before the modernization run.